**Handling oversized or many-frame images in an MCP client**

A GIF with an excessive number of frames, an image with very large dimensions or an oversized file can exhaust the resources of the software loading it. Under the Model Context Protocol (MCP) specification 2026-07-28, withstanding such attacks is required, while capping image and content size is an optional (MAY) measure. The requirement applies to every consumer of MCP icon metadata.